# Handover note: checks before re-registering our S3 bucket

To whoever finishes this change: we are partway through moving our Amazon S3 bucket to a new KMS key. The bucket is customer-owned storage for Enterprise Frontier Safeguards, which is in beta. I have deleted the External Storage (the bucket's registration with Anthropic), which is the first step. Registering the bucket again and activating it is the last step, so please confirm the items below beforehand.

**Why this route is open to us.** We wrote the IAM roles with our own tooling. A team that deployed Anthropic's CloudFormation template or Terraform file has roles configured for a single key, and those files provide no supported way to use another.

| Where to look | What should be true |
| --- | --- |
| Every role other than `media-erasure` | It can use the new key. |
| Write conditions on the `transcripts` and `review` roles | Where they name the key, they cover the new one. |
| Policy on the new key | Amazon S3 is allowed to call `kms:GenerateDataKey`, as in the key policy in our setup file. |
| Default encryption on the bucket | It points to the new key, identified by its key ARN. |
| The new key itself | It meets the requirements for a bucket's key that apply when the bucket and KMS key are created with your own tooling. |

The `kms:GenerateDataKey` row is easy to overlook because it grants access to Amazon S3 and not to one of our roles. S3 Inventory depends on it to deliver its daily reports.